**Q: We run everything in a single workspace today. Is that enough once customers start applying for ZDR?**

A: One workspace isn't enough; you need two. When end customers apply to Anthropic for zero data retention (ZDR) on Claude Platform, keep one workspace with ZDR for end customers that Anthropic has approved and another with 30-day retention for everyone else. Sending an application doesn't change where a customer belongs. Until Anthropic approves an end customer, all of its requests to the models covered by the Platform Zero Data Retention terms must go through the workspace with 30-day retention.